# Worked example: reading two failed EDR install records

An administrator runs an endpoint detection and response (EDR) sensor in Claude's virtual machine (VM), and Claude Desktop has sent two `lam_vm_edr_extension_install_failed` records to the OpenTelemetry collector. The numeric values below are illustrative.

**Record 1**

```
edr_outcome_kind: script_failed
edr_outcome_reason: script_exit_nonzero
exit_code: 1
duration_ms: 4200
guest_reported: true
```

The kind `script_failed` covers an install script that ran and failed, and also one that the VM couldn't start or lost track of. Its common reasons are `script_exit_nonzero`, `script_timeout`, `script_signaled`, `script_not_started` and `script_outcome_unknown`. The `exit_code` attribute accompanies `script_exit_nonzero` and `script_not_started`. This script exited with code 1 in a run that took 4,200 milliseconds.

**Record 2**

```
edr_outcome_kind: unknown
edr_outcome_reason: deadline_exceeded
duration_ms: 60000
guest_reported: true
```

Here Claude Desktop never learned the result, so the script may have run or may not have. The `unknown` kind applies when the VM didn't answer in time, stopped or restarted, or answered in a way the app doesn't accept. Common reasons are `deadline_exceeded`, `vm_stopped` and `malformed_status`. For `malformed_status`, `edr_malformed_check` names the check that the VM's answer failed. For a run that was cut off, `edr_last_observed` holds the last state Claude Desktop saw.

**Attributes the records share.** Both show `duration_ms`, the run time in milliseconds, because `script_failed` and `unknown` are the only failure kinds that include it. Both also show `guest_reported: true`, which holds for `unknown` even when the VM never answered. That attribute is `false` only for `switched_off` and `refused_host`, which Claude Desktop or its Windows VM service decides.